**I assumed our own firewall had to decide which Claude accounts get blocked. Is that how Tenant Restrictions work?**

Not quite, since the job is shared between your network and Anthropic. With Tenant Restrictions, a feature available for Enterprise plans and Console organizations, your network proxy injects an HTTP header into the requests it passes to Claude. That header, `anthropic-allowed-org-ids`, carries the list of organizations you allow.

Anthropic does the enforcing. It validates the header and blocks access from any organization that is not in the allowed list. Your proxy's responsibility is to attach the header correctly to Claude traffic, and the decision to block an unapproved account is made on Anthropic's side.